**Does Claude fetch my MCP server's OAuth metadata at every single sign-in? We use split metadata with an MCP tunnel in Claude Enterprise.**

Not at every one. With split metadata, or with a Tunnel OAuth configuration, Claude saves two documents together: the metadata of the MCP server and the metadata of the authorization server. When both reads succeed, Claude reads both again at a sign-in if the saved copy is more than 5 minutes old.

For example, a member who signs in 2 minutes after the copy was saved doesn't meet that condition, and one who signs in after 10 minutes does. The 5-minute rule holds only when both reads succeed. If either read fails, Claude can keep using the saved copy for up to 24 hours.